An unrecognised option halts the run before any file or folder is made. This happens when the message opens with NAME=value, NAME being two or more capitals and underscores and value a whole number, and NAME is neither DIR nor one of the seven settings ESC_ROUND, WAVE, WAVE_DEEP, MAX_ROUNDS, MIN_ROUNDS, REFINE_STEPS and MAX_COMMIT. Claude is to name the valid choices and note that, if the token belongs to the problem, a file path can carry the problem. The skill enforcing this is `/math-proof:siege` from the math-proof plugin for Claude Code.